**The life of a customer-managed key, stage by stage**

A customer-managed encryption key (CMEK) is a key in your own cloud that Anthropic uses to encrypt certain data at rest. Following one key through time shows where each rule applies.

**Stage 1: enablement.** No organization has to use CMEK; it is an optional feature. An organization that wants it must be eligible, and the way to have it turned on is to get in touch with the Anthropic account team.

**Stage 2: creation.** You make the key yourself, inside a key service that you run in your own cloud. The supported services are Azure Key Vault, AWS KMS, and Google Cloud KMS. The product you use can narrow that list.

**Stage 3: attachment.** This stage can't be walked back. After a key is attached, you can neither remove it nor swap in a different one, so the choices made in stage 2 stay with you.

**Stage 4: taking effect.** The moment the key takes effect splits your data in two. Data written afterward can be protected by your key, while data written earlier is not.

**Stage 5: operation.** While the key is in service, you remain free to rotate it and to audit how it is being used.

**Stage 6: cutting off access, if you choose to.** You can remove Anthropic's access. If you disable the key, allow about an hour: within that time, Anthropic stops being able to decrypt the data under that key.